**"undefined: followSession" in a solar quoting tool**

Compiling a Go quoting app for rooftop solar installers, a developer hits an undefined-name error on `followSession` and searches the Anthropic SDK package for it without luck. No such SDK function exists. It stands for code you write yourself, adapted from the ordinary Claude Managed Agents loop over `StreamEvents`: send the `user.message`, print agent messages, answer `ask` calls, and reconnect until the turn ends.

One cancellable context links that function to the session tool runner, the SDK helper that executes allowed custom tool calls:

```go
runCtx, stop := context.WithCancel(ctx)
go func() {
    defer stop()
    followSession(runCtx)
}()

runner := client.Beta.Sessions.Events.NewToolRunner(runCtx, session.ID, anthropic.SessionToolRunnerOptions{
    Tools: []anthropic.BetaTool{estimateRoof},
})
defer runner.Close()
```

When `followSession` returns, `stop` cancels `runCtx` and the runner ends too. `estimateRoof` is the app's own tool. Pick the latest SDK, as an older runner can run a denied call.